# Dialogue: building a chat window over Claude API async tools

**Front-end engineer:** Our export tool takes minutes, and the chat used to freeze. What changed?

**Back-end engineer:** We use async tools on a model that supports them. The loop answers the export call immediately and sends the output when it's ready, as a late result. Some features are limited or unavailable this way. Meanwhile Claude can call the `wait` tool, and we hold that call by leaving it unanswered for a while.

**Front-end:** Can I show whatever Claude writes just before it waits?

**Back-end:** Show it when it's there. That text doesn't always reach us as a `text` block, so the window can't depend on it.

**Front-end:** What if the user types during a hold?

**Back-end:** The hold ends. One `user` message carries the wait answer, any late results, and the user's text last. If the export is still running, we follow Anthropic's recommendation and append a space plus this text to the wait answer's `content`:

```text
If a message from the user follows that you have not answered and it needs a tool call, make that call now. Otherwise write your reply in a response with no call, even if you can only say that the work is still running. Do not call wait in that response.
```

**Front-end:** And if they type while Claude is calling the search tool?

**Back-end:** Then no wait answer exists to carry that text, and Claude's reply often doesn't reach us. If the message can wait, we keep it until Claude calls only `wait` or ends its turn.